A design agency's two front-end developers compare screens. Both want a session in the Claude Desktop Code tab to work on a separate copy of their Git repository, but the control Marco describes isn't where Lena looks.

They want **Worktree**, which runs a session in its own Git worktree, an isolated copy of the project. Its position depends on the layout:

- **Current layout**: **Worktree** is in the row under the prompt box.
- **Earlier layout**: it is a **worktree** checkbox beside the branch name, above the prompt box.
- **Third-party provider, with the prompt box not in the middle of the window**: if the row shows the project folder control but no **Worktree**, click the project folder control and turn on **Worktree**.

A prompt box in the middle of the window is a separate case that uses the **Runs on** menu. Either way, it must be on before the session starts.